Maintenance week has arrived for an IT ticketing product whose similar-ticket finder was set up a while ago. The settings file lists several older model names, and the engineer assigned to refresh them needs to know what came after each.

The finder pairs the Claude API with embeddings and rerankers from Voyage AI by MongoDB, since Anthropic has no embedding model. Embeddings turn text into vectors, and rerankers order documents by relevance to a query. The generations line up this way:

| Older model | Newer model |
| --- | --- |
| `voyage-3-large` | `voyage-4-large` |
| `voyage-3.5` | `voyage-4` |
| `voyage-3.5-lite` | `voyage-4-lite` |
| `voyage-code-3` | `voyage-code-4` |
| `rerank-2.5` | `rerank-3` |
| `rerank-2.5-lite` | `rerank-3-lite` |

Before scheduling the change, the engineer should read "Model deprecations, lifecycle states, and support" in the MongoDB documentation, which gives each model's lifecycle status and recommended replacement.